Voice dictation in the Claude Code VS Code extension has time limits that depend on whether the panel is visible. With the panel visible and a working connection and microphone, a recording ends after 60 seconds with no recognized words, or 10 minutes after it starts. Once you hide the panel, the limits shrink: the recording ends after 15 seconds with no recognized words, or two minutes after you hid it. Keep the panel visible while you dictate.